**The fast-mode-2026-02-01 beta header on Claude Opus 5.5**

`fast-mode-2026-02-01` is the beta header that API requests send to use fast mode while the feature is in research preview. For Claude Opus 5.5 that preview is over, so Anthropic says the header is no longer needed on requests to this model. Code that still sends it keeps working: according to the changelog, nothing breaks. The header should be kept on requests to Claude Opus 5 and Claude Opus 4.8.

```
fast-mode-2026-02-01
```